**Worked example: a small alignment request with the Auxi plugin**

Suppose a person has added the Auxi plugin from the Claude marketplace and has a slide on which three text boxes sit unevenly. They write to Claude: "Align the three boxes on this slide."

*Is the request too minor for the plugin's skill?* It is not. The plugin includes a skill named "auxi", and the skill's description says: "Use this skill for any PowerPoint request, even a small one". It goes on to name a presentation, deck, slides or .pptx as the things such a request can involve, and it lists aligning among the tasks. This request mentions a slide and asks for aligning, so it matches the description on both counts.

*What else could follow in the same deck?* The "auxi" skill is described as a way to operate PowerPoint through auxi and to edit, format, check and brand-check slides and decks. If the person next asked Claude to change the wording of a title, that would be editing. Asking for a brand check on the whole deck would also fall within the skill's described work.

*What has to be in place first?* The plugin's listing states that the auxi add-in must be running in PowerPoint for most tools. The person in this example should therefore have the add-in running in PowerPoint before asking for the alignment, because adding the plugin to Claude does not by itself meet that condition.